Where the code runs decides which authentication method suits a Claude Managed Agents (beta) project on the Claude API. A CI pipeline, or a server that has an identity provider, calls for Workload Identity Federation. A developer building and testing on their own machine is in the local development case, and there the recommended option is to sign in through the `ant` CLI with `ant auth login`.